`ANTHROPIC_FEDERATION_RULE_ID`, `ANTHROPIC_ORGANIZATION_ID`, `ANTHROPIC_SERVICE_ACCOUNT_ID`, `ANTHROPIC_IDENTITY_TOKEN`, and `ANTHROPIC_IDENTITY_TOKEN_FILE` are Anthropic's federation variables. None should be set when the `ant` CLI works with Claude Models on Google Cloud (Anthropic managed). The same goes for an API key, an authentication token, and a configuration profile named by `--profile` or `ANTHROPIC_PROFILE`. The CLI can use any of them instead of the Google Cloud settings, or stop with an error, for example when the federation set is partial or the profile doesn't exist. With several credentials set, it prints a note naming its choice.